**A status light that stopped changing**

Olga's monitoring panel shows a colored light for each running agent session. After a routine dependency upgrade the lights never change, although the agents still work normally. She has begun polling sessions on a timer to compensate.

Her panel listens for `session_state_changed` events from the Claude Agent SDK for TypeScript, and version 0.2.83 changed those events to opt-in. From that release on, an application received them only after setting an environment variable:

```sh
CLAUDE_CODE_EMIT_SESSION_STATE_EVENTS=1
```

Olga sets `CLAUDE_CODE_EMIT_SESSION_STATE_EVENTS` to `1`, the events arrive again, and she can remove the polling. If she supplies the variable through `options.env` on version 0.2.113 or later, she spreads `process.env` into the object as well, because that option replaces the subprocess environment.